**Why a blocked host may still get through in Claude Tag**

If one Claude Tag Bundle blocks a host and requests to it are still let through, the way Bundles are attached can explain it. Closeness to the channel matters, since a Bundle attached nearer to the channel is able to override a block that comes from another Bundle. This rule applies to blocks created with Create Bundle Domain in the beta Claude API, the endpoint that adds allow or block entries known as Bundle Domains:

```
POST /v1/organizations/claude_tag/bundles/{bundle_id}/domains
```